**Q: Claude Code keeps stopping to check with me. Is there a setting for how much it does on its own, and do I have to restart to change it?**

The setting you want is the permission mode. A permission mode in Claude Code determines which actions Claude can take during a session without asking you first, and each mode strikes its own balance between convenience and oversight.

No restart is needed, because you can change the mode of a running session at any time. The control depends on where you are working:

- In the CLI, press Shift+Tab.
- In VS Code, use the mode indicator.
- In Desktop, use the mode selector.

The modes are Manual (`default`), `acceptEdits`, `plan`, `auto`, `dontAsk`, and `bypassPermissions`.